A fast mode deployment on Claude in Microsoft Foundry fixes the speed for the requests it receives. Fast mode, Claude's premium option for higher output tokens per second, has model IDs ending in `-fast` on this platform. Requests go to a deployment of such a model with the `speed` field omitted. Each deployment returns an error when given a `speed` value it does not support, and the model's own support for that speed makes no difference. A `claude-opus-5-5` deployment rejects `"fast"`, so the request belongs on a `claude-opus-5-5-fast` deployment.